**What is Form Design & Copy in the Claude plugin marketplace, and who makes it?**

Form Design & Copy is a plugin from Automations.app, listed in the Claude plugin marketplace. It bundles 12 skills, and its listing describes two jobs for them: designing forms for websites and writing form copy that is focused on conversion. Design here covers things such as responsive HTML form previews and multi-step flows, while the copy side covers the words a visitor reads on the form, from field labels to thank-you messages. The listing gives the full title as "Form Design & Copy - Automations.app", so the maker's name appears alongside the plugin's name.